**Q: I enabled sub-agents in the Agent SDK workshop's briefing demo and the briefing reads about the same as it did with just tools. Did I break something?**

Probably not. For a simple request, Claude Agent SDK sub-agents (workers that run in their own isolated contexts) may not feel dramatically better than plain tools. The gain shows up on complex requests. In this Python demo, whose main agent runs `claude-sonnet-4-6`, try: "compare Tinplate and Bucklefern Commerce Holdings on product velocity and financial health." The main agent can spawn parallel researchers, one for each company, and synthesize their findings without drowning in raw search results. To confirm that delegation is happening, look for `Task` tool calls in the console.